**If a control is missing from the Security posture response, can I mark it passed?**

*My thinking was that no entry means no problem. I have a stored Compliance API attestation activity for it.*

Never report it as Passed (`passed`). When a stored activity's control has no entry in the endpoint's response, your daily check has nothing to compare, and the correct report is that the control is not in the response.

Some entries that are present also drop out before comparison. Skip any whose `status` is `descriptive`, `not_applicable`, or `not_evaluated`. The last value has an extra effect: a run on which the control shows `not_evaluated` does not count for that control.